**Annotated listing: the four form fields of an Okta token request**

AWS, Google Cloud and Kubernetes place an identity token inside a workload's runtime, through a projected file or a local metadata endpoint. Okta provides neither. Under Workload Identity Federation (WIF), where a workload trades a provider-signed JSON Web Token (JWT) for a short-lived Anthropic access token, an Okta workload has to request that JWT from Okta's token endpoint and hand it to the Anthropic SDK as the identity token. In Python the request is wrapped in a function with no parameters that returns a `str`:

```python
import os
import httpx2


def fetch_okta_token() -> str:
    response = httpx2.post(
        f"{os.environ['OKTA_ISSUER']}/v1/token",
        data={
            "grant_type": "client_credentials",
            "scope": "anthropic.access",
            "client_assertion_type": "urn:ietf:params:oauth:client-assertion-type:jwt-bearer",
            "client_assertion": build_signed_client_assertion(),
        },
    )
    response.raise_for_status()
    return response.json()["access_token"]
```

- `grant_type` selects the OAuth 2.0 `client_credentials` grant, which Okta service applications use.
- `scope` names a scope granted on the custom authorization server. `anthropic.access` is an example name, and Okta rejects requests that include no granted scope.
- `client_assertion_type` is set to the `jwt-bearer` URN shown and accompanies the assertion.
- `client_assertion` is an RFC 7523 JWT that the workload builds and signs with its Okta app's private key. `build_signed_client_assertion()` stands for the workload's own code that does this.

Two JWTs are therefore involved. The assertion authenticates the workload to Okta, and the `access_token` in Okta's response is what gets exchanged with Anthropic.

The function stores nothing between calls, and that is deliberate. The Python SDK receives it through `identity_token_provider` and invokes it each time the Anthropic access token approaches expiry. Every invocation should yield a fresh Okta token instead of one cached indefinitely.